A newly added background worker in a parts-catalog search product fails on every call with 403 `user_profile_not_billable`, while the main web server charges the same distributors without trouble. A teammate had given the worker an API key that was lying around in the team vault.

For this error in Claude Platform OAuth linked billing (beta), the credential is the first thing to examine. A request that bills a customer must authenticate in one of two ways: as the app's operator service account, which is chosen in the app's setup in the Claude Console, or with a customer's access token. The Claude API refuses anything else.

An API key that isn't bound to a service account is one such refused credential. A service account that operates no OAuth app is another, including a former operator that has been replaced. Correct the worker's credential; asking distributors to link again doesn't repair it.